**Our team is starting on Claude Managed Agents. I assumed we'd write a setup script that POSTs our agent and environment definitions to the REST API. Is that the usual way?**

For most users, the recommended route is to describe agents and environments in files, keep those files in version control, and sync them with the CLI command `ant apply`. That replaces the hand-written setup script you're planning.

The REST endpoints sit underneath: they are the API that both the `ant` CLI and the SDKs drive. If you do call those endpoints directly, each request needs `anthropic-version`, your API key, and the beta header `anthropic-beta: managed-agents-2026-04-01`, because Managed Agents is in beta.